**Q: A colleague mentioned that Anthropic has some kind of discount for researchers. What is it, and who is it for?**

That is the Claude Team plan for scientists, an Anthropic program that lets scientists at academic and nonprofit research institutions around the world get Claude at a discounted rate to start. The offer carries conditions. Availability is limited, so the promotional pricing is not guaranteed to every group that applies. Your final price is confirmed only after verification at sign-up, and the program's terms apply. For-profit companies, contract research organizations and industry R&D teams are pointed instead to Anthropic's Team and Enterprise plans.